**Capping effort for one model in Claude Desktop**

An administrator can keep users of a given model below the top effort levels on devices with Claude Desktop v2.110.0 (2026-09-15) or newer. With a ceiling of `high`, for example, `xhigh` and `max` disappear for that model in Chat, Cowork and Code, the app never requests them, and Code sessions stay within the ceiling. The valid ceilings are `low`, `medium`, `high`, `xhigh` and `max`, and anything else, such as a typo, restricts the model to `low`. Older versions show all levels regardless. The ceiling is the `maxEffort` value on that model's `inferenceModels` entry.